**Version requirement for `Button` children**

The `children` prop of a `Button` element in a Claude Code mod carries a version condition. A mod is a plugin with a hooks module, and `Button` is one of the elements its `ui.render` hook can return. If the children are anything other than a single string, the button requires Claude Code v2.1.295 or later. The Desktop app draws those children, whereas the VS Code extension shows the button's `label` prop in their place.